A request for a holiday window sign, typed into a Claude chat, produces a design file that opens on a canvas next to the conversation. Anthropic used that example in its September 16, 2026 changelog entry to show design work happening within a chat. The product behind it is Claude Design, which as of that date operates inside conversations, with its template in beta on paid plans.